At an online retailer, alerts sometimes sit untouched because everyone assumes a colleague has already asked @Claude to investigate. A site reliability engineer has started typing "@Claude" under each alert by hand, which does nothing for the hours she is asleep.

Claude Tag removes that manual step when two conditions are met. Proactive replies, the setting labelled Respond automatically, must be on. The alert integration must also include @Claude in each alert it posts. With both in place, Claude Tag picks up every paging alert that tags it and replies in the alert's thread, and no person on the team has to tag Claude. She turns on Respond automatically, adds @Claude to the integration's alert message, and stops doing the tagging herself.